**Headers and payloads disappeared from my logs after switching to pino**

*Last week my debug output from the Anthropic TypeScript SDK included request headers and bodies. I moved it to pino, kept everything at debug level, and now I get one line of text per event. Did I break something?*

Nothing is broken. Whether headers and bodies show up depends on which logger prints the SDK's messages. Some loggers, pino among them, print just the message text.

The SDK's default logger, `globalThis.console`, prints headers and bodies, which is what you saw before. It has a limit of its own: Node.js and Bun shorten nested values, so a request's `messages` field appears as `[Array]`. If you return to it, note that the SDK redacts some authentication headers, such as `authorization` and `x-api-key`, while sensitive data in bodies might remain visible.